A running result answers a slow call immediately. In this async tools exchange on the Messages API, `claude-opus-5-6` calls the custom tool `run_tests`, and the application replies in the next `user` message:

```json
{ "role": "assistant", "content": [
  { "type": "tool_use", "id": "toolu_01", "name": "run_tests", "input": { "package": "api" } }
] },
{ "role": "user", "content": [
  { "type": "tool_result", "tool_use_id": "toolu_01", "content": "Started job 12. The tests are still running.", "status": "running" }
] }
```

The `status` value leaves `toolu_01` open, so the test outcome can follow in a later `tool_result` block. Claude Opus 4.8 and newer models support this.